**Syntax for enabling `javascript_exec` in Claude's browser tool?**

Add a `configs` map to the toolset's entry in `tools`, keyed by the member tool's name:

```json
{"type": "browser_toolset_20260801", "configs": {"javascript_exec": {"enabled": true}}}
```

The other members of the Claude API's browser toolset that start disabled (`file_upload`, `read_console` and `read_network`) are turned on through `configs` in the same manner. Enable a member only if your application's executor implements it and the task calls for it.

For `javascript_exec` there is a further limit. It runs with the full privileges of the page, so restrict it to browser sessions that hold no credentials.